Console, while a developer edits a Claude Managed Agents configuration in its agent builder, shows the API request that is equivalent to those settings. When the developer is satisfied with the configuration, that request can be copied into code, which removes the need to compose it by hand. The Claude Console agent builder is in beta on every model.